# Design note: readable labels for boolean settings in a change log

An internal admin page shows recent organization setting changes, drawn from the Compliance API endpoint `GET /v1/compliance/activities`. The relevant records are `ClaudeOrganizationSettingsUpdated` activities. Each has an `updates` array with one object per changed setting, and each object has an optional `type` that defaults to the setting's identifier, plus optional `current_value` and `previous_value` fields that accept null.

The page maps `type` to a label with an explicit Python table. This first version covers eight settings whose values are all booleans or null:

```python
BOOLEAN_LABELS = {
    "claude_code_github_analytics_enabled": "Claude Code GitHub analytics",
    "claude_code_metrics_logging_enabled": "Claude Code metrics logging",
    "claude_code_hide_managed_environments": "Claude Code hide managed environments",
    "claude_code_allow_session_pool_moves": "Claude Code allow session pool moves",
    "claude_code_disable_anthropic_compute": "Claude Code disable Anthropic compute",
    "lti_course_projects_enabled": "LTI course projects",
    "inline_visualizations_enabled": "Inline visualizations",
    "managed_agents_enabled": "Managed agents",
}
```

An explicit table was chosen over pattern matching for two reasons. Suffixes are unreliable: the hide managed environments, allow session pool moves and disable Anthropic compute settings are boolean, yet none of their identifiers ends in `_enabled`. Prefixes are incomplete as well, since the LTI course projects, inline visualizations and managed agents identifiers begin with no product name.

Keys use the `type` string and not the object name. The managed agents update is the `ManagedAgentsEnabled` object, but the value found in the JSON is `"managed_agents_enabled"`.

Labels keep verbs such as "hide" and "disable", and the page prints true, false or null beside them. A row reading "disable Anthropic compute: true" then describes the setting as it is named. Any `type` missing from the table is displayed with its raw identifier and values.